Marisol runs a two-person agency that builds booking websites for small clinics and salons. She has been pasting requests for single functions into an AI tool and doing everything else by hand: setting up the project, wiring things together, shipping releases and answering bug reports afterward. She assumed AI help stopped once the code was written.

Claude Code covers more ground than that. It is designed to work alongside a developer through every phase of a software project, from initial setup to deployment and support. The useful mental model is another engineer on the team, a collaborative partner and not only a code generator. For Marisol, this means bringing Claude Code in when she starts a new client project, keeping it involved while she builds features, and turning to it again when she deploys the site or supports it after launch.